**Q: Where in a Claude Approvals policy am I allowed to use `claude/code_review`? Can I have it there without it changing who approves?**

You have two options. `claude/code_review`, the prebuilt classifier that tells a rule whether Code Review passed, can be read in any condition in your policy file, `.claude/approvals.yml`:

```yaml
if: "claude/code_review = pass"
```

It can also be listed under a rule's `advisory` key. A classifier under `advisory` runs but decides nothing, which fits the second half of your question. Use a condition when the `pass` or `fail` answer should affect who has to approve. Claude Approvals is a public beta for organizations on Team and Enterprise plans.